Engineering teams and software companies are the audience Anthropic names when it pitches Claude for programming work. In Anthropic's words, Claude is "the not-so-secret advantage for world class engineering teams and software companies," and the company positions it under the heading "Leading AI for developers." These claims appear at the top of Anthropic's coding solutions page, found at claude.com/solutions/coding.